**Does the compaction summarizer see earlier thinking if I customize the prompt?**

*From threshold compaction I learned that custom instructions make the summarizer skip earlier thinking. I assume on-demand compaction has the same catch?*

It doesn't. The behavior you remember belongs to threshold compaction: with custom instructions, on models with preserved thinking, it leaves earlier thinking out.

On-demand compaction on the Claude API (beta `compact-2026-09-04`, requested with `"compaction": {"type": "summarize"}`) works differently. Its summarizer reads the entire conversation, including the earlier thinking, whether you supply custom `instructions` or rely on the server's summarization prompt. You can write your own prompt without cutting the summarizer off from that reasoning. Such `instructions` do replace the server's prompt completely, so include a request for text only and no tool call.